**Our product looks like one of Anthropic's example offerings. Can we just copy its classification?**

Use the example as a starting point, then check your own product. Claude Platform classifies offerings built on Claude as promptable or non-promptable, and each published example describes a typical version of that kind of product. Yours might work differently, so classify it by what your end customers can actually do.

Small product decisions can change the answer. A shopping assistant that returns catalog listings is non-promptable, while one that also returns Claude's unrestricted replies is promptable. A support assistant that answers only from your help content and declines everything else is non-promptable, but it becomes promptable if end customers can have it write code or an essay. The product's category name doesn't settle the question.